Re-entering custom settings text after a Windows Microsoft 365 update blanks it is easy only if a copy exists, so a Claude for M365 user should keep one in a document. Copying from a single app is not enough, because the text is stored per Office app. The user goes through each app in turn, opens **⋮ > Settings**, and copies the **Instructions** text, adding **Writing style** when the app is Outlook.